`web_fetch_20260309` and later versions of web fetch, the server-side Claude API tool that retrieves page content for Claude, accept the option `use_cache: false`. Setting it bypasses the fetch cache. The option is meant for two cases only: the user asks for fresh content, or the page changes quickly. In other situations it should be left out. The version `web_fetch_20260318` is later than `web_fetch_20260309`, so it accepts the option too.